Which model, workspace or service tier accounts for an organization's Claude API tokens? For a Claude Console organization with an existing integration, the legacy Usage and Cost API answers this with organization-wide token consumption broken down along all three lines. Requests carry an Admin API key or another Admin API credential, since keys scoped to a single workspace don't work. They go to the usage endpoint at `https://api.anthropic.com/v1/organizations/usage_report/messages`. The beta Usage and Cost Analytics API is the recommended choice when building something new.